**Setup problems that begin with a page reload**

Reloading the page is the first move for three failures that can occur when adding the Claude Science plugins (beta) in Claude. A setup window that never opens calls for a reload and another attempt. The same goes for a notice reporting that Claude Science couldn't be turned on. One case needs a further step, which is going to claude.ai/science after the reload and adding it there. That case is the message "Claude Science needs to be set up first".